To find out which workspace a credential resolved to on a Claude API call, read the response headers. A workspace ID such as `wrkspc_01AbCdEfGhJkLmNpQrStUvWx` comes back in `anthropic-workspace-id`, and requests that resolve to the organization's default workspace receive this header too. To learn which organization owns the credential used for the request, read the companion response header, `anthropic-organization-id`.